# Briefing: Sample Code for Zoom RTMS Projects

**Subject.** This briefing covers the Zoom GitHub repositories that the `zoom-rtms` skill lists for Realtime Media Streams (RTMS). The skill belongs to the partner-built Zoom plugin for Claude in `anthropics/knowledge-work-plugins`.

**Design context.** The skill directs Claude to regard RTMS as a backend service for receiving and processing media streams, and warns against modeling it as a frontend-only SDK. The server takes in audio, video, screen share, chat and transcript, applies AI or analytics, and then stores or forwards the data. Adding a frontend is a choice: a Zoom App SDK app or a web dashboard may read the processed data from the backend over WebSocket, SSE or another transport.

**Official repositories.** Five are listed, all under the `zoom` organization.

- `zoom/rtms` is the main SDK repository.
- `zoom/rtms-samples` holds RTMSManager, boilerplates and AI samples.
- `zoom/rtms-quickstart-js` is the JavaScript SDK quickstart.
- `zoom/rtms-quickstart-py` is the Python SDK quickstart.
- `zoom/rtms-sdk-cpp` is the C++ SDK.

**AI integration samples.** A separate group of three covers AI use of the streams.

- `rtms-meeting-assistant-starter-kit` is an AI meeting assistant with summaries.
- `arlo-meeting-assistant` is described as a production meeting assistant with a database.
- `videosdk-rtms-transcribe-audio` demonstrates Whisper transcription.

**Reading the lists.** The quickstarts are divided by language, one for JavaScript and one for Python, and C++ has its own SDK repository. Two of the AI samples are meeting assistants, and the third concerns transcription.